An IT administrator at a logistics firm keeps a spreadsheet of departments and wants a script to set up a matching group for each one in the company's Claude tenant, instead of clicking through settings by hand. The Claude API has an endpoint for this: Create RBAC Group, called as `POST /v1/organizations/rbac_groups`. Each call creates one RBAC Group in the Claude Enterprise tenant, using the name sent in the request body.

Her plan depends on the kind of organization that she administers. The RBAC Groups API is available to Claude Enterprise organizations only. If her firm is a Claude Enterprise organization, the script can loop over the spreadsheet and send one POST per department to `https://api.anthropic.com/v1/organizations/rbac_groups`. An organization that is not on Claude Enterprise cannot use this API.